New to her infrastructure team, Fatima is drawing up notes on how the company's Anthropic organization checks that a token really came from the trusted identity provider. She cannot tell where the keys for that check come from.

The Anthropic Terraform provider, currently in public beta, answers this through the `jwks` attribute of its `anthropic_federation_issuer` data source. JWKS stands for JSON Web Key Set, and the attribute describes how signing keys are obtained for signature verification. It has three nested blocks, one for each method: `discovery`, `explicit_url` and `inline`. All three are read-only.

```hcl
data "anthropic_federation_issuer" "main" {
  federation_issuer_id = var.federation_issuer_id
}

output "key_source" {
  value = data.anthropic_federation_issuer.main.jwks
}
```

Reading this output tells Fatima how the keys for that issuer are obtained.